A makerspace runs a 3D print queue with a Claude connector. A volunteer argues that members who picked **Continue with Claude** have already approved something on Claude's approval page, so the queue's own "allow access" page is redundant for them.

That page, the permission screen, is always shown when signing in with Claude, a beta service. Anyone can add `idp_hint=claude` to a URL, so the parameter proves nothing about the person or about the OAuth client that sent the request. The client might not be Claude, and this screen is where a member can see who is asking. It displays three details:

- The client's name
- The host of the client's `redirect_uri`
- The email address of the member's account with the print queue